Seeing what the commerce-agents shopping agent answered, which UI payloads it produced, which tools it called and what the turn cost takes one command on the Claude Agent SDK runtime. A single request such as the following prints the reply, each presentation payload in JSON form, the tool calls and the cost:

```bash
python shopping-agent/runtime-agent-sdk/main.py --once "a light tent for two under $250"
```

Dropping `--once` and its message starts an interactive chat with the mock store instead. This `main.py` is the console of the `shopping_agent_sdk` package.